Until this quarter, a veterinary practice software vendor sent its agents only typed notes. Now the team is adopting the Files API, and the operations lead asks whether the servers must grow. Each self-hosted Claude Managed Agents server currently has 4 vCPUs and 8 GiB of memory, chosen because big summary jobs often run nearly 128 agents together.

Those jobs are dynamic workflows (beta), where an agent writes a script that starts many agents and combines their results. For a server whose runs often approach 128 workflow agents, the maximum with the default `scheduler.max_concurrent_turns`, using the Files API adds 1 GiB to the recommended memory. Each server goes from 8 GiB to 9 GiB. The CPU recommendation stays at 4 vCPUs.

On Kubernetes, raise `limits.memory` under `server.resources` in the server values file and leave `requests.cpu` alone. On Docker Compose, size the host for the extra memory.